Deep research scenarios that require analyzing large amounts of information, along with productivity applications, were areas where You.com found one model a good fit. The company cited that model's advanced reasoning, its ability to handle complex tasks and its natural tone when selecting it as a key AI model for the platform. The model was Claude, as Anthropic's customer story on You.com reports without specifying a version.